**Q: Wasn't monday.com's "AI month" the launch event for its agent-first platform?**

No. "AI month" was an internal effort in May 2025, a year before the agent-first product launched in May 2026. An August 2026 claude.com article says monday.com's rebuild unfolded in three phases, and AI month belonged to the first. In that phase, as frontier LLM technology matured and customer excitement grew, monday teams worked on embedding AI capabilities into the original platform. The effort culminated in AI month, four weeks dedicated to shipping AI features or products across the company.